The maintainer of a desktop code editor launches Model Context Protocol (MCP) servers as child processes. She would like them to speak the same transport as remote servers, but she doesn't want to give up what running as a subprocess provides.

"HTTP over stdio" is the item on the MCP roadmap (updated 2026-11-16) that fits her wish. The Transports Working Group owns it. The plan makes Streamable HTTP the single binding, spoken over stdin/stdout for local servers. The maintainers believe HTTP/2 over stdio can provide multiplexed HTTP transport while retaining the security and lifecycle guarantees of a subprocess. That is a stated belief about a planned deliverable, which may arrive in a different form or be deferred. She can bring her editor's needs to the Transports Working Group while the work is under way.